A mobile game studio's player-statistics bot guesses whether Claude's script is waiting for data by scanning the reply for phrases like "I'll query". The guess is often wrong.

Programmatic tool calling on the Claude API, where Claude Opus 5.6 calls your tools from code in a code execution container (`code_execution_20260120` or later), provides structured signals. A response waiting on your client has `stop_reason: "tool_use"` together with a `tool_use` block whose `caller` names a code execution version:

```json
"caller": { "type": "code_execution_20260120", "tool_id": "srvtoolu_abc123" }
```

That tag reads `code_execution_20260120` even when the request declared `code_execution_20260521`. Inspect `caller` on every block, since a traditional call shows `{ "type": "direct" }`. A tool's `allowed_callers` setting guides Claude without blocking direct calls at the API level, so the bot should be ready for either kind.